In the compose-outreach skill of the Common Room plugin (a partner-built plugin in Anthropic's knowledge-work-plugins repository), each part of a call script has a defined job. The Opening states the caller's name and company, then references the specific hook, the reason for the call, immediately. The Value Bridge explains why the call is worth the prospect's time *right now*, tied to a concrete outcome. The Ask is single, specific and low-friction, for example: "Do you have 15 minutes to explore if that's relevant?"